**Three of the effort settings on Claude Sonnet 5 sound like "smart mode" to me: `high`, `xhigh`, `max`. When does each make sense?**

The effort parameter trades Claude Sonnet 5's intelligence against the tokens it spends, and these three levels have distinct jobs.

- `high` is the default. It balances token usage and intelligence and suits most use cases, so start here.
- `xhigh`, short for "extra high," is the recommended setting for the hardest coding and agentic use cases.
- `max` gives absolute maximum capability and places no constraints on token spending.

In practice, everyday work stays on `high`, and your toughest coding or agent jobs move up to `xhigh`. At any of the three, leave headroom in `max_tokens` for thinking and tool calls.